**Questions and answers on refused External Storage requests in the Claude API**

The Claude API's beta External Storage endpoints (`/v1/organizations/external_storage`) manage buckets that an organization registers from its own cloud account. A new bucket is saved as `pending_configuration` and verified when it is activated.

*A request came back with `storage_verification_failed`. Did part of it take effect?*
No. This HTTP 400 error means that the storage failed verification and the request changed nothing. Its details, typed `BetaStorageVerificationFailedErrorDetails`, include `failed_checks`, which has one entry for each check that failed and serves as the list of things to fix. Each entry gives the check's name in `check`, such as `versioning`, along with a `message`.

*What does `unsupported_region` point to?*
It points to `provider_config.region`. The API answers with HTTP 400 and this code when External Storage is not available in the region named there. The accompanying details type is `BetaUnsupportedRegionErrorDetails`.

*When is sending the same request again the right response?*
That is the remedy for `storage_changed_concurrently`, an HTTP 409 error, with one step first. A different request altered the storage setting while this one was in progress, so this one left the setting alone. The caller reads the Workspace and then repeats the request if the change is still wanted.

*How does the caller learn which setting was changed by the other request?*
The string `field` names it. It appears in `BetaStorageChangedConcurrentlyErrorDetails` beside `error_code: "storage_changed_concurrently"`.